An architect named Olumide is drawing up a roadmap for his company's Model Context Protocol (MCP) client. For one add-on that is still maturing, he wants to know whether it will stay optional or end up in the main protocol.

For MCP extensions at the Beta stage, there is a signal to read. Each Beta extension states its intended destination, which is either Stable, where it remains an extension, or Core, meaning promotion into the core specification. MCP Tasks, for instance, is listed as Beta with Core as its destination, while Skills over MCP is listed as Beta with its destination not yet stated. The destination may change while the extension is in Beta, so Olumide should treat it as an intention and re-check it before committing his roadmap.